An autonomous 4-phase search by the discover-brand agent is the fourth of six steps in the Brand Voice plugin's brand discovery. Three steps precede it: Claude reads settings from `.claude/brand-voice.local.md`, validates which platforms are covered, and briefly confirms with the user which platforms to search and whether transcripts are included. Two steps follow it: presenting the discovery report and offering next steps. This sequence comes from the discover-brand skill and is what the `/brand-voice:discover-brand` command in Claude Cowork tells Claude to follow.